**effort for a Managed Agent: separate field or what?**

It goes inside `model`. The required `model` field on a CreateAgent request in Claude Managed Agents (the beta enabled by `anthropic-beta: managed-agents-2026-04-01`) takes two forms. The short one is a bare string naming the model:

```json
{ "name": "Researcher", "model": "claude-opus-5-6" }
```

The long one is an object with the shape `{id, speed?, effort?, inference_geo?}`. Here `id` holds the model name and the three keys marked with a question mark are optional:

```json
{ "name": "Researcher", "model": { "id": "claude-opus-5-6" } }
```

Add `effort`, `speed` or `inference_geo` beside `id` when you want to set them, and keep the string when the name is all you need. Whichever form you choose, `model` can't be left out of the request.